**The webhook server in the Zoom plugin's meeting-events example**

Step 3 of "Meeting Details with Event Subscription", a use case in the partner-built Zoom plugin in the anthropics/knowledge-work-plugins repository, is a Node.js server written with Express. It parses request bodies with `express.json()`, loads the `crypto` module for hashing, accepts Zoom meeting webhooks at `POST /webhooks/zoom`, and listens on port 3000. The webhook secret comes from the `ZOOM_WEBHOOK_SECRET` environment variable.

```javascript
const express = require('express');
const crypto = require('crypto');

const app = express();
app.use(express.json());

app.post('/webhooks/zoom', async (req, res) => {
  const WEBHOOK_SECRET = process.env.ZOOM_WEBHOOK_SECRET;
  // ...
});
```